`claude-haiku-5-5` carries no date suffix and has no separate alias beside it; it is a fixed model ID. It selects Claude Haiku 5.5 on five offerings: the Claude API, Claude Platform on AWS, Microsoft Foundry, Claude Models on Google Cloud (Anthropic managed), and Claude Models on Google Cloud (Google managed). Amazon Bedrock is the exception, since its endpoints use prefixed IDs such as `anthropic.claude-haiku-5-5`.